AI Fluency: Framework & Foundations is an optional additional course for participants in AI Fluency for pK-12 Train the Trainer, the Claude Academy course that prepares pK–12 educators to train colleagues in AI fluency. It is suggested for those who want a deeper foundational understanding, and participants may complete it if they wish.